An enterprise seller of warehouse software often finds that a prospect arrives with a pointed question that seems planted by a rival. He would like answers ready, and some early questions of his own.

The competitive-brief skill in Anthropic's marketing plugin covers both directions in its battlecard, a one-page competitor reference for sales and marketing teams. "Landmines to Set" are questions to ask prospects early that highlight your advantages. The skill offers three templates:

- "How do you currently handle [area where competitor is weak]?"
- "How important is [capability you have that they lack]?"
- "Have you considered [risk that your product mitigates]?"

"Landmines to Defuse" are the reverse: questions competitors might encourage prospects to ask you, written down with prepared responses. The seller would fill the brackets from what he knows of the rival and draft answers to the questions he expects it to plant.